A ferry timetable app has a dozen TypeScript functions exposed to Claude through JSON Schema. The lead developer is considering a move to Zod and fears that every definition will need restructuring.

Little would change. In the Anthropic TypeScript SDK, both helpers for the beta tool runner (the feature that executes tools on Claude's behalf) accept a single object with `name`, `description`, `inputSchema`, and `run`. What differs is the value of `inputSchema`.

With `betaTool()`, it is a JSON Schema object:

```typescript
inputSchema: {
  type: "object",
  properties: { port: { type: "string", description: "Departure port" } },
  required: ["port"]
}
```

With `betaZodTool()`, it is a Zod schema:

```typescript
inputSchema: z.object({ port: z.string().describe("Departure port") })
```

Switching calls for Zod 3.25.0 or later and brings Zod validation, whereas input to a `betaTool()` tool goes unvalidated at runtime unless `run` checks it.